# Pull request review and scheduled scan compared

The Claude Security plugin for Claude Code scans for vulnerabilities in GitHub Actions in two ways, and a repository can use either or both.

| | Pull request review | Scheduled scan |
| --- | --- | --- |
| Looks at | The change | The whole repository |
| Result | A review, and later its suggested fixes | A report in the job summary, with no suggested fixes |
| Cost | The lower of the two | Can be much higher, even on a small repository |

**Reach.** Because a review looks for flaws in the change, two kinds of flaw are left for the scheduled scan to find: those in code that merged before the action was added, and those that a review missed. The wider scan is not always total. It can set aside folders that hold no product code, such as tests, and the Coverage section of its report names them.

**Output.** The scheduled report becomes sparser in one case. If a finding is a hard-coded credential, the job summary gives only the place, severity and CWE of each finding. Teams that want findings tracked as alerts can add code scanning.

**Time and money.** The plugin's CI guide says that a whole-repository scan can take hours. It can also exceed the job's time limit, and in that event no report is left behind. Model choice matters here: the guide states that Fable, which is the default, costs several times as much as Opus on this kind of scan, and for that reason the scheduled sample sets `model: opus`. The advice is to look at the time and cost of the first run, then reduce both if needed by lowering `scan_effort` or by changing `model`.